Claude survey results aggregate while the survey is live and are seen by opening the survey. They include total responses and response rate, the split between Cowork and chat responses, and bar charts for multi-select questions. Written responses appear in a feed tagged by group, surface, and date, and filtering that feed by group isolates a single department or team. Surveys are in beta for Enterprise plans.